**Q: How do I edit an organization invite I already created with the Anthropic Rust SDK? I can't find the method.**

You can't find it because `client.organization().invites()` has no `update` method. The Anthropic Rust SDK offers four operations on invites:

- `create(InviteCreateParams)` sends `POST /v1/organizations/invites` and returns `OrganizationInvite`.
- `retrieve(InviteRetrieveParams)` sends `GET /v1/organizations/invites/{invite_id}` and also returns `OrganizationInvite`.
- `list(InviteListParams)` sends `GET /v1/organizations/invites` and returns `Page<OrganizationInvite>`.
- `delete(InviteDeleteParams)` sends `DELETE /v1/organizations/invites/{invite_id}` and returns `InviteDeleteResponse`.

The return types are what you get after awaiting each call. For an invite that already exists, the methods that address it by `invite_id` are `retrieve` and `delete`.